**Does `from` on the Access Transparency consistency endpoint take a date? I want to check the log against how it looked on Monday.**

It takes a tree size. A checkpoint is the signed statement that commits to every entry in the transparency log so far, and it carries the tree size. With `GET /v1/compliance/transparency_log/consistency?from={size}` (beta, Compliance API), you pass the size from an earlier checkpoint you hold, and the returned proof always extends to the latest published checkpoint.

Your Monday check is therefore possible only if you saved a checkpoint on Monday. The API never serves historical checkpoints, so one that you discarded cannot be requested again. Keep the checkpoints you are served, and send the saved one's tree size as `from`.